**`prefix_mismatch_behavior: "drop_block"`**

`prefix_mismatch_behavior` is one of the Claude API's thinking block binding settings. Setting it to `"drop_block"` and sending the `thinking-binding-controls-2026-08-01` beta header makes the API drop mismatched thinking blocks itself. With threshold compaction (beta), this replaces manual removal of thinking from turns kept after a `compaction` summary. The name is `prefixMismatchBehavior` in the Java and PHP SDKs and `PrefixMismatchBehavior` in C# and Go. On Claude Sonnet 5.5 and Claude Haiku 5.5 it works only with `thinking: {"type": "adaptive"}`.